When a GitHub pull request conflicts with its base branch, an agent can try merging that base branch in and resolving the conflicts. When a check fails, the same agent can try a repair, provided the cause is in code the pull request touches. Both are attempts, and both are the work of PR Steward, which Claude organizations on a Team or Enterprise plan can use in public beta.